Sessions, not conversations, are what gets counted for projects in Claude's new projects experience: rows report `distinct_session_count` in place of the classic `distinct_conversation_count`. A deleted project has `null` for both `project_status` and `project_name`. A private or unnamed project also has a `null` name, and a project that is not deleted has the status `active` or `archived`. These rows come from `/v1/organizations/analytics/projects` in the Claude Enterprise Analytics API. It shares its query parameters with `/v1/organizations/analytics/apps/chat/projects`, but its `project_id` filter takes only `chan_` IDs.